**Q: My session died halfway through an eval hill-climbing loop on a Claude app, and I lost track of everything. How should progress be saved?**

Write state after every round, not at the end. A new session should be able to read `_state.json` and the `vN/` directories (one per round) and pick up exactly where the interrupted one stopped.

Scores alone may not be enough. If the proposer/analyzer, the component that reads failures and proposes changes, runs as its own long-lived session, save its working artifacts under the flow directory that holds the loop's files as well. Those artifacts are the traces and scores it was handed and its rationale for each change. With them stored, an interrupted loop can reconstruct the proposer along with the score history.